Details about the Zoom Video SDK for Android should be checked against the official docs at build time, because dynamic pages can be missed when the docs subpages are crawled. The caution is one of the items under "Contradictions or drift to watch" in the Android versioning reference of the Zoom plugin for Claude, held in anthropics/knowledge-work-plugins.